Reaching the Netlify platform through an AI agent is the purpose stated by one plugin listing in the Claude marketplace. That listing says the platform's "full power" is available from the user's agent, which is the listing's own characterization of what the plugin offers. The plugin it describes is named Netlify and appears at claude.com/marketplace/plugins/netlify, where it is presented as a way to create, deploy, manage and secure websites.